To make a demo feel faster, Sofia wants her coding assistant to run whatever function the model picks without pausing. The functions come from several Model Context Protocol (MCP) servers, and she hasn't read what all of them do.

In MCP these functions are called tools: functions a server offers for the AI model to execute. The Tool Safety principle in the MCP specification, version 2026-07-28, says tools represent arbitrary code execution and must be treated with appropriate caution. Sofia's assistant is a host, the LLM application that initiates connections, and hosts must obtain explicit user consent before invoking any tool. Users should also understand what each tool does before they authorize it. So her assistant needs an approval step ahead of tool invocation, along with enough explanation for the person to make an informed choice.